**Can I script changes to a Claude Tag Bundle's blocked domains and service credentials, and will I need a new key for it?**

Yes to scripting, and possibly no new key. As of December 22, 2026, the Claude Tag API can manage a Claude Tag Bundle's service credentials along with its allowed or blocked domains. The endpoints are in beta, they are for Claude Enterprise organizations, and requests must carry this beta header:

```
experimental-claude-tag-2026-10-21
```

An existing Enterprise Admin API key works if it has the `write:claude_tag` scope. Any key that already holds that scope is able to make these credential and domain changes.